**Troubleshooting order for an unselectable bucket**

A bucket that can't be chosen during workspace creation has one thing to verify before you ask for help: whether it passed its test. Amazon S3 buckets and Google Cloud Storage buckets both have to clear that check, which the Claude Console calls **Test setup**, before a workspace with Enterprise Frontier Safeguards (beta, Claude Platform) can use them. Contact your Anthropic account team if a passing test doesn't explain the problem. Do the same if workspace creation never completes.